**Model Training change in Anthropic's Privacy Policy (2025)**

The Model Training change in Anthropic's Privacy Policy stated that Anthropic may use chats and coding sessions to improve Claude, if the user chooses to allow it. It covered users of Anthropic's consumer products: Claude Free, Pro, and Max, and Claude Code when used with these accounts. The change was announced for September 28, 2025, and its effective date was later moved to October 8, 2025.